A travel-planning chat app shows an empty first bubble. Its developer starts each conversation with the traveler's request included in the create call, then searches the response for that text and finds nothing.

The message was not lost. In Claude Managed Agents (beta), `initial_events`, the events supplied when a session is created, are not echoed on the create response. They are read back from the session's event list. In Python, where `session` is the object that `client.beta.sessions.create` returned:

```python
for event in client.beta.sessions.events.list(session.id):
    if event.type == "user.message":
        for block in event.content:
            if block.type == "text":
                print(f"Seeded event: {block.text}")
```

The loop keeps only `user.message` events and reads the `text` blocks in each event's `content`. The app can fill its first bubble from `block.text`.